**How does the sample loop treat slow tools differently from fast ones?**

*Reading Anthropic's Python async tool loop for the Claude Messages API. What does each kind of call get back?*

Both kinds get an answer right away. A call to a slow tool such as `run_tests` starts the work and receives a running result:

```json
{
  "type": "tool_result",
  "tool_use_id": "toolu_01",
  "content": "Job 12 started.",
  "status": "running"
}
```

A call to a quick tool receives its final result, even while the tests are still running.

The slow call's outcome goes out later as a late result, which is another `tool_result` block for the same call. Whenever the loop answers calls, it puts any late results that are ready in that same message. If the tests finish just as Claude calls a quick tool, one message carries both results.